**Cooke: project and contract work on Claude and monday.com**

Cooke is a family seafood business that began in 1985 in Blacks Harbour, New Brunswick. Anthropic's article of August 20, 2026 on monday.com's agent-first rebuild describes its growth from a single farm site holding 5,000 salmon into the world's largest family-owned seafood company, with operations in 16 countries.

As of that article, three functions at Cooke run on Claude and the monday.com work platform together: project delivery, resource management, and contract management.

In project delivery, Cooke's product managers give Claude approved charters and requirements, and Claude turns them into initial project plans. They also use Claude to generate status reports and to surface risks and issues. Those risks and issues feed straight into the company's RAID logs, the records Cooke keeps in monday that receive them. This work spans roughly 200 projects, a figure that counts both active and proposed ones.

On resource management, Patti Stevens, director of strategy at Cooke, describes the two tools as a pair: "Together, monday and Claude help us read team capacity and make smarter allocation calls." She also describes a change in how the company relates to the platform itself: "Monday used to be a platform we had to update. Now we operate from it."